**Being interrupted only when CI fails**

You may want every CI result for a pull request recorded in a Slack thread while being tagged only when something goes wrong. Claude Tag supports this through the wording of the request. Passing runs are posted to the thread without a tag, and a failed run is the one case that calls for your attention. A message like this one sets it up:

```text
@Claude watch PR #482 in acme/data-pipeline. When CI finishes, post the result here, and tag me if anything failed.
```

The words that do the filtering are "tag me if anything failed".